**Is "chunk 17" acceptable as a search result title?**

*Our vector store has no headings, so I fill the title with chunk numbers. Claude reads the text anyway, yeah?*

Claude gets the text, but the title matters too, because every citation carries the `title` and `source` you supplied. A label like "chunk 17" tells a reader nothing about where an answer came from.

In the Claude API, `title` is a required field on a `search_result` block. Best practice is to make it descriptive, make sure it accurately reflects what the result contains, and format titles consistently across results:

```json
{
  "type": "search_result",
  "source": "https://docs.company.com/pricing",
  "title": "Pricing Plans",
  "content": [{ "type": "text", "text": "The Starter plan is billed per user." }]
}
```

A passage about refunds should not be titled "Pricing Plans" either, since accuracy counts as much as readability.